**Doesn't Asana's AI leadership say teams should rethink their processes from scratch before adopting AI?**

It says the opposite. Eric Pelz, Head of Technology for AI at Asana, argued in Anthropic's customer story on Asana for starting from what a team already does: "The most effective way to adopt AI across your team is in the context of your existing work and processes." He continued, "Rather than redefining how you work from first principles, you can build on top of how you already collaborate, utilizing AI to remove bottlenecks, add helpful insights, or even preemptively escalate to get support." Those three uses are the ones Pelz named for AI layered onto existing collaboration.